**Q: Planning our migration timeline. Which Claude API restrictions for `limited` sandboxes are enforced before December 14, 2026?**

Three groups already fail from a `limited` cloud sandbox in Claude Managed Agents (beta), whichever organization owns the key:

- Creating or updating an `mcp_oauth` vault credential with a `refresh` block.
- Validating an `mcp_oauth` vault credential.
- Memory writes through the API: creating, updating or deleting memory stores or memories, archiving a memory store, or redacting a memory version.

No other listed restriction applies before December 14, 2026. The remaining errors reach sandboxes in stages starting on that date, so a call may keep succeeding for a while afterward. Move every restricted call out of the sandbox even if it still works when you test it.